The breadth pass is the only kind of round in eval hill-climbing that bundles unrelated fixes to a Claude-powered app. It exists for gaps that are each too small to measure alone. Every other round of the loop, which edits the app and reruns a fixed eval, carries a single hypothesis about why cases fail, in one patch that is kept or reverted whole. Fixes for different behaviors stay out of that patch.